**Quality in the Claude for Manufacturing OEE reference**

The quality component of OEE, as defined in the OEE reference of Claude for Manufacturing's `daily-production-report` skill, is:

```
Quality = good count / total count
```

Total count is good plus scrap plus rework, following the plant's own convention. The file singles out rework as the ambiguous category. A part reworked into conformance was not made right the first time, so first-pass yield excludes it from the good count.